Memory sync on a self-hosted Claude Managed Agents worker (beta) is triggered by tool calls, and no background timer drives it. After each call to a tool that runs in your sandbox, such as `bash`, `read`, or a custom tool, the worker checks whether the sync interval has elapsed since its last sync. The default interval is 15 seconds. If enough time has passed, it writes memories that changed in the store to disk and uploads the files the agent changed. The tool call itself doesn't need to involve memory.